Logging in to a website during a handed-off task doesn't have to put a password into the chat. In Claude Desktop's built-in browser, Claude may respond to a login request with a form that displays the site's address. After confirming that address, the person types their credentials or declines, and the browser passes what they typed to the site. This is the secure sign-in form. It doesn't remove every risk, since anything the site shows back on the page may be readable by Claude, and a signed-in session lets Claude act as that person there.